**Q: Our Amazon Bedrock account is in AWS GovCloud (US). Can I enable the Claude models for Claude Desktop on 3P there directly and leave the commercial account alone?**

A: No, two accounts are involved and the order matters. Enable the Claude models in the linked commercial AWS account first, and then enable them in the GovCloud account. AWS describes the procedure in "Access Amazon Bedrock foundation models in AWS GovCloud (US)" in its own documentation.

Before you begin, use AWS's list of models by region to confirm that the Claude models you want are offered in the region you plan to set as `inferenceBedrockRegion` for Claude Desktop on 3P.